**Evaluating three proposals for a Claude invoice-parsing agent**

A team's agent extracts line items from invoices at high volume, and a script verifies that the items sum to the stated total. Three engineers each propose a change.

**Proposal 1: switch to the newest, most capable model.** Among the newest models that Anthropic measured, cost and capability climb from Claude Haiku 5.5 through Claude Sonnet 5.5 and Claude Opus 5.5 to the frontier model, Claude Fable 5.2. A newer model can make each task cheaper or more expensive. *Verdict:* run candidates on real invoices and rank them by cost per completed task, not by price per token.

**Proposal 2: lean on the verification script.** Checkable output enables two savings. High-volume work of this kind should be tried on Claude Haiku 5.5 first. The team can also process every invoice at `low` effort and send only the ones that fail the check back through at `high`. Anthropic's tests put that pattern about 40% below the cost of running everything at `high`, with an equal pass rate. *Verdict:* test both savings now.

**Proposal 3: show the agent a clock.** Telling the model that time matters and displaying elapsed time shortened runs by 7% to 47% in Anthropic's tests, at the price of a few points of score. It is a tradeoff lever for finishing sooner. *Verdict:* adopt it only if run time is the complaint and the measured loss in pass rate is acceptable.

Both percentages come from Anthropic-internal, directional results that carry no guarantee, so each verdict depends on a trial with the team's own invoices.